`ValueError` is what the Claude API Python SDK raises for a non-streaming request with a large `max_tokens` when it estimates that the request will exceed about 10 minutes. The SDK refuses such requests because idle connections drop. The check rests on the SDK's estimate of duration and concerns only requests made without streaming, such as `client.messages.create()` without `stream=True`.